Model, system prompt and tools have their home on the agent object in Claude Managed Agents (beta). A coding-assistant agent, for example, is given its model and instructions when it is created, and sessions refer to it. If one run should use other settings, the change can be confined to that single session, which still names an existing agent. The session does this by supplying its `agent` field in the form called `agent_with_overrides`.